**Entries in the selector that you never made**

Hannah opens Claude Desktop's Code tab, the app's Claude Code interface, and finds several entries named in the list where she picks where Claude runs. She didn't add them and wonders whether someone else used her computer.

Desktop created them. The first time you open the Code tab in the current layout, Desktop makes up to eight saved environments, drawn from the local and SSH folders you used most in the last month. A saved environment records where Claude runs and, for local and SSH, which folders it works in, so Hannah's frequent projects are ready to start from.

She is free to change or remove any of them. Hovering over an entry in the environment selector and clicking the gear icon opens **Edit environment**, where **Delete environment** removes a local or SSH entry she doesn't want.